Whatever files your process can read or overwrite, an agent's tool call can read or overwrite too, and custom tools or MCP servers served from the same sandbox inherit the worker's permissions in the same way. For self-hosted Claude Managed Agents (beta), the remedy is a minimally privileged process user and a short list of mounted directories limited to what the tools need. Together these bound the tool-execution blast radius.